**New to this, so maybe a silly question: if a teammate pushes straight to our default branch, does Claude Approvals check that too?**

It doesn't. Claude Approvals puts its check on the GitHub pull requests that it evaluates, and a push made directly to the default branch gets no check. Your Approvals policy, the repository file that says who has to approve a change, therefore asks nobody to approve that push.

The fix is on GitHub's side: require pull requests on the default branch. Also make the **Claude Approvals** check a required check and enforce the policy, because the check blocks a merge only where GitHub requires it, and a policy in observe mode lets pull requests merge without human review.